The bar for a topology candidate, meaning a proposed team of models in an eval-driven Claude cost-reduction search, is the model×effort frontier. Step 2 of the search order produces that frontier by walking through combinations of model and effort level and measuring cost and score. The test is phrased as a question: "does this beat what the effort dial gives for free?" A team that cannot outdo the frontier has not cleared the bar and is left out of the app's configuration.